Claude Managed Agents runs on four supported platforms, and each one lists the same status:

| Platform | Status |
| --- | --- |
| Claude API | beta |
| Amazon Bedrock | beta |
| Claude Platform on AWS | beta |
| Claude Models on Google Cloud (Anthropic managed) | beta |

The feature lets developers build autonomous agents. The Claude API has no head start in status over the three cloud platforms, since it too is marked beta.